Excluding usernames that begin with "admin" is often done with a negative lookahead, which Claude structured outputs (JSON outputs and tools with `strict: true`) don't support:

```json
{ "type": "string", "pattern": "^(?!admin)\\w+$" }
```

Positive lookahead `(?=...)` and lookbehind assertions are unavailable too. So are backreferences like `\1` and `\2`, the boundaries `\b` and `\B`, and complex `{n,m}` quantifiers spanning large ranges. All of these gaps belong to the `pattern` keyword. Claude 5.5 and earlier models have some different rules and limits.